With ten minutes before a planning meeting, a product owner wants a single page showing which vulnerabilities have fixes and which do not. The Claude Security plugin for Claude Code writes that page as `PATCHES.md`, the one-page index in `<report dir>/patches/`.

It lists the patches written, each noted as verified by a panel of agents. A coverage caveat is flagged when `untested` is true, which means no test in the project's own suite exercises the patched code. It then lists the units (selected findings) with no patch, saying after how many attempts or that the finding was not confirmed, and why. The index also includes the attack paths the reviewers set aside and the instructions for applying the patches.